**Q: Go SDK tool runner, long agent sessions against Claude. What do I pass so the history gets compacted once it passes some token count?**

Pass the `compact_20260112` edit in the request's `context_management` parameter. That turns on server-side compaction at a token threshold, which is handled on Anthropic's servers and works together with the tool runner, the SDK helper for tool-using conversations.

Skip `compaction_control` if you come across it in examples. That option configures client-side compaction, where the SDK has Claude summarize the history and then replaces it, and the Go tool runner doesn't support it. The C#, Java and PHP tool runners are in the same position, and so is the Python SDK's tool runner in v1.0 and later. All five languages use the `compact_20260112` edit instead.